# Design note: user identity in Claude Desktop on 3P telemetry

Claude Desktop on 3P (third-party mode) can report to an organization's OpenTelemetry collector. Two attributes in that data describe who is using the app, and they follow different rules.

**`enduser.id`.** The boolean key `endUserAttribution` ("End-user attribution", since version 1.25927.0) does three things together. It displays the signed-in user's identity in the app, adds that identity to Claude's system prompt, and sends it to the collector as `enduser.id`. The identity is taken from the user's sign-in. When sign-in supplies none, the OS login name is used.

An administrator can also place a static `enduser.id` in `otlpResourceAttributes`. In telemetry the static value wins over the identity from sign-in, and it is sent even when `endUserAttribution` is off. Turning the key off is therefore not enough to stop `enduser.id` if a static one is configured.

**`process.owner`.** This attribute holds the OS login name and is always sent, whatever `endUserAttribution` says. To replace its value, set a static `process.owner` in `otlpResourceAttributes`.

**An event that uses the same collector.** The key `inferenceMaxTokensPerWindow` caps each user's input and output tokens per window, once `inferenceTokenWindowHours` is also set. When that limit stops Claude on a device, the device sends `custom3p_token_limit_reached`, and the collector can alert an admin. The event is sent on two conditions: `otlpEndpoint` is set, and `otlpDesktopLogLevel` is not `off`.